To make Claude Haiku 5.5 respond faster or more cheaply, a developer has two controls. One turns off the model's default adaptive thinking entirely by sending `thinking: {"type": "disabled"}`, which is available when effort is `high` or lower. The other adjusts the balance among quality, speed, and cost, and it is the preferred route on Claude Haiku 5.5: the `effort` parameter. Setting it is optional.